Silent callbacks and half-working features in a Zoom Meeting SDK Electron app call for three checks. Order comes first: controller callbacks need to be registered before the app invokes actions. Duplicate initialization of a singleton across multiple processes should be avoided. Finally, the feature's availability has to be confirmed for both the account type and the meeting type in use. The Zoom plugin for Claude collects this guidance in its "Common Issues" page, in the entry titled "Callback silence or partial feature behavior".